A data engineer named Kofi hands a Claude agent a small task, sleeps for a fixed minute, and hopes that the answer is ready. Sometimes he waits too long, and sometimes he reads too early.

The polling pattern in Claude Managed Agents replaces the guess. He sends the task to the session (one agent run), then checks its latest event every two seconds in the Python SDK:

```python
client.beta.sessions.events.send(session_id=..., events=[...])
while True:
    time.sleep(2)
    events = client.beta.sessions.events.list(session.id).data
    last = events[-1] if events else None
    if last and last.type == "session.status_terminated":
        break
    if (
        last
        and last.type == "session.status_idle"
        and last.stop_reason
        and last.stop_reason.type == "end_turn"
    ):
        break
```

The `end_turn` check matters because a session also goes idle when a custom tool call needs a response. After the loop, Kofi walks `events` and prints the text of the `agent.message` events.